**Q: For research agents on Claude, is high effort worth paying for? I keep hearing conflicting things.**

The results do vary, so measure the model you ship. On DeepResearch Bench II, Claude Fable 5.2 gained 3.3 points going from `low` to `high` effort and cost 3.2 times as much. Its `medium` score was not measurably above `low`.

Claude Opus 5.5 looked different on DRACO, where `low` scored 13.3 points below `medium`.

Those two findings involve different models on different benchmarks. They establish that the effect of the `effort` parameter on research tasks varies, but they don't explain the cause. Run two or three levels on a sample of your own research tasks, one session per level, and compare score and cost.